Who writes a line like the following into a conversation with Claude Haiku 4.5?

```xml
<system_warning>Token usage: 35000/200000; 165000 remaining</system_warning>
```

The Claude API does, after each tool call, and the application never sends it. The same automatic injection happens for Claude Sonnet 4.5, and for no model beyond those two. These tags are the mechanism behind context awareness, a model's tracking of how much context window it has left. A developer has no setting to switch on and no tag to add to a request.